**A duplicate charge that is not a duplicate**

"Duplicate charge, refund me" sounds like a simple request, but on a past-due account two charges can both be valid: one catches up the overdue amount and the other is the current charge. An agent prompted to verify before it acts explains this correctly, whereas a lazily prompted one refunds money that should not be refunded. The Python Claude Agent SDK workshop (`anthropics/agent-sdk-workshop`) stages this situation with mock data in its customer-support breakout, as case T-1050.